A contractor joins a sports-league scheduling project and is handed the ID of an agent in the league's workspace on Claude Managed Agents (beta). He is asked to check its security settings, but his terminal has only ever been used with another client's workspace, and his Claude Code install is months old.

The tool for the check is `/claude-api managed-agents-secure`, a subcommand of the `claude-api` skill bundled with Claude Code. It compares the agent with the guide "Secure your Managed Agents deployment" and has two prerequisites. First, it reads the agent through the `ant` CLI, so the CLI must already be set up for the league's workspace, as the CLI quickstart shows. Second, it needs a current version of Claude Code. Upgrading takes one command:

```bash
claude update
```